A support agent at a cloud-configuration scanner gets a ticket: "Can you check whether our account got connected to Anthropic?" She asks an engineer, who fetches the customer's record from the Claude API and searches it for something like a connected flag.

The search comes up empty because a Claude Platform user profile, the record whose ID the platform sends on one end customer's requests, has no field that says whether it is linked to that customer's Anthropic organization.

The customer can answer the question directly. After logging in to Anthropic's Verification Portal at `portal.anthropic.com`, they can see the linked user profile under **Linked accounts**. What the engineer can read from the user profile is different information: its `programs` field shows which Anthropic programs apply to it.